Retrieving and listing Meta advertising data is what several tool names in one Claude marketplace plugin point to. The retrieval names are `get_meta_insights`, `get_meta_actions`, `get_meta_ad_config`, `get_meta_ad_identities` and `get_meta_audience`. The listing names are `list_meta_audiences`, `list_meta_objects`, `list_ad_accounts` and `list_organization_members`. Three others complete the group: `describe_creative`, `get_brand_research` and `contact_support`. All twelve sit beside the creation and upload tools of Extuitive's Lena.